It is a student's first week in a housing clinic. He now holds a list of possible statutes, case topics and search queries, and he has no idea which to open first.

The roadmap from the research-start skill, in the legal-clinic plugin of Anthropic's claude-for-legal repository, answers under the heading "What to do with this". It gives five steps:

1. Start with a secondary source to get the framework.
2. Find and read the primary statutes, and confirm that the roadmap's citations are current.
3. Run the searches and find the leading cases.
4. Run everything through a citator, which verifies that it is good law, before relying on it.
5. Come back and run `/memo` to scaffold the analysis once the rule is found.

The confirming and checking steps are his because every cite in the roadmap is a lead to verify, not an authority to rely on.